**Why new Code tab sessions in Claude Desktop began starting in Auto mode**

New Code tab sessions began opening in Auto mode, on models that support it, with Claude Desktop v2.9939.2 (2026-09-24), even when the administrator had configured nothing. Devices on older releases keep Auto mode off in that situation, since they read the missing setting as `false`. Under v2.9939.2, `true` kept the Code tab behavior and added Auto mode to Cowork, where a session still opens by asking before each action unless the user's last choice was "Automatically approve". An explicit `false` took Auto mode out of both tabs. The managed configuration key is `autoModeEnabled`.